By default, a project without its own `CLAUDE.md` gets its `AGENTS.md` loaded as project instructions in Claude Code, under the option value `claude-md-or-agents-md`. Choosing `claude-md-and-agents-md` loads both files side by side. With `claude-md`, only `CLAUDE.md` is used, read as the engine reads it, while `managed-only` keeps the organization's instruction files and drops those of the project and the person. Placement and framing of `AGENTS.md` match the engine's treatment of `CLAUDE.md` exactly, with nested files arriving on a `Read`. The built-in mod behind this option is `agents-md`.